Mid-conversation system messages (`role: "system"` entries appended to `messages` in the Claude Messages API) are supported on these models: `claude-fable-5-2`, `claude-mythos-5-2`, `claude-fable-5-1`, `claude-mythos-5-1`, `claude-fable-5`, `claude-mythos-5`, `claude-opus-5-6`, `claude-opus-5-5`, `claude-opus-5`, `claude-sonnet-5-6`, `claude-sonnet-5-5`, `claude-haiku-5-5` and `claude-opus-4-8`. A developer whose model does not support the feature has two options. One is to migrate to a supported model, and the other is to put the instruction in the top-level `system` field instead.